Copy review at an event-ticketing company turned up three candidate labels for a control that connects a customer's Claude organization for billing: "Connect Claude billing", "Continue with Claude" and "Link your Claude account". The developer needs to know which one to ship, and none of them is right. That control is the Linked billing button of Claude Platform OAuth, and it uses a single phrase: **Link your Claude organization**. The second and third candidates come from the list for the other Claude button, the sign-in button, which has six permitted phrases. The Linked billing button offers no such list, even though the two buttons share one design. The developer replaces all three drafts with "Link your Claude organization". Claude Platform OAuth is a Beta Service; it can change during the beta and might not be suitable for production use.